**Forum Thread: Why Is Web Search Disabled in the Terraform Quickstart?**

**Question.** I copied `examples/managed-agents/quickstart` from the GitHub repository `anthropics/terraform-provider-anthropic` as my first configuration for the Anthropic Terraform provider (beta). The agent has web search and web fetch switched off. Can I delete those lines?

**Answer.** Look at the environment before you do. In Claude Managed Agents, an environment is the isolated cloud container where an agent's tools run, and Terraform declares it with `anthropic_beta_environment`. The quickstart gives it limited networking:

```hcl
config = {
  cloud = {
    networking = {
      limited = {
        allow_package_managers = true
      }
    }
  }
}
```

With that setting the container can reach package registries and code hosts, and nothing else. The restriction is not confined to commands that run in the container, because web search and web fetch are subject to it as well. The quickstart sets no `allowed_hosts`, so a search would come back without results and a fetch without pages.

That is the reason for these lines in the `anthropic_beta_agent` resource:

```hcl
tools = [
  {
    agent_toolset_20260401 = {
      configs = [
        { web_search = { enabled = false } },
        { web_fetch = { enabled = false } },
      ]
    }
  },
]
```

`agent_toolset_20260401` is the built-in toolset. Each entry in its `configs` list is an object whose key names one tool and whose value holds the setting for that tool. If these two tools were on while the environment stayed as it is, the agent would have two tools that return nothing.

**Follow-up.** What else does the example contain?

**Answer.** It has three parts: the environment with limited networking, the agent with those two web tools off, and outputs for the IDs that a session needs.